# Reading Guide: The Artifacts of `examples/run1-webshop`

Anthropic's oncall-kit repository keeps a full, fictional setup run of the On-Call Kit in `examples/run1-webshop`. The subject is `#checkout-oncall`, a payments and checkout channel at a made-up web shop. CI was avoided on purpose, so that the run shows the kit finding a team's own failure classes. The files in the directory are artifacts of the setup phases, and the run produced the following outputs.

- **`STACK.md`** comes from Phase 0, Discover, which probes the channel's connections, four in this run. The file maps capabilities to connected tools. The probe found that the pager credential could read incidents but got a 403 when listing services, and this was recorded as a gap rather than papered over.
- **Drafted references** come from Phase 1, Mine. Three were drafted for the final failure classes, `card-declines`, `webhook-lag` and `checkout-latency`, and one is included in the directory.
- **`lessons.md`** was seeded in the same phase with 33 entries, matching the 33 mined incidents.
- **The routing tree** is the third kind of Phase 1 output. It carried two flagged conflicts: CODEOWNERS said `@payments-core`, but threads showed `@risk-eng` actually responding to decline spikes.
- **`ONCALL.md`** is included as later amended. Among other things, it records the cadence targets of the weather routine.
- **`weather-week.md`** shows one week of that routine's cycle log: six posts, dozens of silent cycles, and every skip with a reason.

The weather routine reports status and is opt-in. The fictional team turned it on in month two, on 2026-07-06, after two incidents overlapped and "what's the state of things" questions spiked.